**Q: I'm planning to build an internal tool on top of the MCP Registry. Is it stable enough to depend on yet?**

Plan for change. The MCP Registry, the Model Context Protocol service at `https://registry.modelcontextprotocol.io`, is currently in preview. Until it reaches general availability, two things may happen: breaking changes, and data resets. Your tool should not assume that today's behavior or today's data will carry through to general availability unchanged.

If something goes wrong while you build, report it on GitHub at https://github.com/modelcontextprotocol/registry/issues, which is where issues with the MCP Registry go during the preview.